**Hi! I keep copying files out of our GitHub repo into a Claude Desktop project by hand, and they go stale. Is there a better way?**

There may be, depending on how your organization set things up. Claude Desktop v20.12914.0 (2026-12-31) added a way for users of third-party (3P) deployments to add files from a GitHub repository to a project on their own computer. After the files are in the project, Sync gets the newest version.

Two conditions have to hold. Your organization must provide the built-in GitHub connector, and the `projectCoordinatorEnabled` setting must be off. If you don't see the option, ask your administrator about those two things.